**Finding out who belongs to an RBAC Group in Claude Enterprise**

To check who is in a particular RBAC Group of a Claude Enterprise tenant, a client of the Claude organization API issues a GET request against the group's `members` path. The request needs the ID of the group, which replaces `{rbac_group_id}`. This operation is called List RBAC Group Members:

```
GET /v1/organizations/rbac_groups/{rbac_group_id}/members
```